At a company that builds a code-review service, an engineer tries to have Claude Code generate the check for which clients can be offered zero data retention (ZDR) on Claude Platform. He has run `claude update` and is in the repository that builds the service's requests, yet this prompt gets him nowhere:

```text
/claude-api customer-zdr-eligibility
```

The cause may be how Claude Code is set up. The prompt doesn't work under any of three conditions:

- Claude Code runs through a cloud platform.
- Claude Code runs through a Claude apps gateway.
- Telemetry is off.

One condition is enough to stop it. The engineer checks how his Claude Code connects and whether telemetry is on, and runs the prompt from a setup where none of the three applies.